**Three values to copy if the database will be used again**

The password, the encryption key, and any earlier keys are what you need to keep for an outside database to be usable after self-hosted Claude Managed Agents is removed from Kubernetes. The database is left in place, but the Secrets that store these values are deleted, so save them before the first uninstall step. Earlier keys are found under `CMA_STORE__CREDENTIALS_ENCRYPTION_KEYS_RETIRING`. Unless `earlierNames: true` in the server values file gives them their earlier names, the Secrets to read are `cma-server-db` and `cma-server-keys`.